The review-issue command in anthropics/claude-cookbooks states that the repository "is for cookbook issues, not community showcases". When a GitHub issue shares an external project or resource, Claude is told to thank the author, redirect them to better venues, and close the issue after redirecting. The command's example reply says community resources aren't tracked as GitHub issues and names two alternatives: the #share-your-project channel on Anthropic's Discord (https://anthropic.com/discord) and the r/ClaudeAI community on Reddit.